**Do I have to opt the Claude SDK's beta tool runner into message threads? I remember it sending the full conversation each loop.**

No opt-in is needed in current releases. In SDK releases that ship the thread helper, such as Python `anthropic` 2.2.0 and TypeScript `@anthropic-ai/sdk` 1.2.0 or later, the beta tool runner uses a message thread by default on platforms that support threads. Message threads are a beta Messages API feature that keeps the conversation on the server briefly, so later requests carry only new messages.

The runner's thread uses the `continue_unthreaded` behavior. If the API returns `thread_unsupported_request`, the runner re-sends that turn without the `thread` field and leaves the field off every later turn too.